External Storage records, which the Admin API uses to represent customer-owned buckets for Enterprise Frontier Safeguards (EFS, in beta), carry each bucket's status. The record is Anthropic's, separate from the bucket itself. Fetch one by ID with the Python SDK:

```python
client = anthropic.Anthropic()

storage = client.beta.organization.external_storage.retrieve(
    "estrg_01SDCCSbTxrXDpWc1phhtcfK"
)

print(f"status: {storage.status.type}")
```

The printed value is `pending_configuration`, `available`, `active`, or `draining`. Seeing `active` doesn't prove delivery, since it can show before objects reach the bucket.